"Without-skill runs consistently fail on table extraction expectations (0% pass rate)" is a sample of a well-formed benchmark note. It makes one specific observation and identifies the runs and expectations it means. Notes of this kind are required to rest on the data instead of speculation and to reveal something that aggregate metrics leave out, and context that helps interpret the numbers is also called for. These standards apply to the analyzer agent of Anthropic's skill-creator plugin when it reviews benchmark runs.